**Can one search pull up all of a service's tools together?**

*Chatty question, sorry! Our Claude API agent has tools called `post`, `new_issue`, `list_channels` and `open_pr`. I'd love for related ones to be found as a family.*

Put the family in the name. The tool search tool, which Claude uses to load tools on demand from your catalog, searches tool names among other fields. When names carry a consistent prefix by service or resource, a single search matches the whole group. Your four could become:

- `slack_post_message` and `slack_list_channels`
- `github_create_issue` and `github_open_pull_request`

A search for `slack_` or `github_` then matches every tool for that service. Each search returns up to 5 matches unless Claude sets a different `limit`. Make the rest of each name clear and descriptive as well: `slack_post_message` says far more than `post`.